**I was going to call my skill claude-notes and put some angle-bracket tags in its YAML header. Any problem with that?**

Both choices are forbidden under the security notes in Anthropic's Complete Guide to Building Skills for Claude. Skill names with a "claude" or "anthropic" prefix are reserved, so claude-notes needs a different name. XML angle brackets (< >) are barred from a skill's YAML frontmatter as a security restriction, so the tags have to come out. A third item is on the same forbidden list: code execution in the YAML. The frontmatter is read with safe YAML parsing, and the guide gives that as the reason code execution is not permitted there.